Each quarter a meal-kit company's founders want the same brief on rival services: who they are, where they are strong or exposed, and how to respond. The developer automating this with Claude needs a structure to begin from.

Anthropic's competitor-analysis example provides one. It is a sample output for Claude to follow, which is more effective than abstract instructions. SWOT stands for strengths, weaknesses, opportunities and threats.

```text
<competitor>
  <name>Rival Inc</name>
  <overview>A 50-word summary.</overview>
  <swot>
    <strengths>- Bullet points</strengths>
    <weaknesses>- Bullet points</weaknesses>
    <opportunities>- Bullet points</opportunities>
    <threats>- Bullet points</threats>
  </swot>
  <strategy>A 30-word strategic response.</strategy>
</competitor>
```

The placeholders carry instructions of their own: 50 words for `<overview>`, 30 words for `<strategy>`, and "- Bullet points" in each of the four SWOT tags. The developer introduces the block with "Output following this example format:" and names the rival meal-kit services afterward.